`SameSite=None` and `Secure=true` are the cookie settings that Zoom Apps require. A Zoom App's frontend runs in Zoom's embedded browser, and that browser needs cookies set with both attributes. The Zoom plugin's `zoom-apps-sdk` skill, in the anthropics/knowledge-work-plugins repository, warns that without them sessions fail silently, so no error message points to the cookies as the cause.